Google Cloud and Vertex AI have different provider packages in Anthropic's C# SDK, so finding one of them does not mean finding the other. The anthropics/anthropic-sdk-csharp repository holds the Vertex AI provider under the name Anthropic.Vertex. For the Google Cloud provider, including its individual changelog of releases, the package to look up is Anthropic.GoogleCloud.